**API key user here. Default prompt cache TTL in Claude Code?**

Five minutes. That default time to live (TTL) covers both of Claude Code's request buckets: the main conversation (interactive turns, `-p` runs, Agent SDK turns) and everything else (subagents, workflows, compaction, session titles, and similar requests).

The same five-minute default applies if you run Claude Code through a cloud provider, or if you have a Claude subscription and are drawing on usage credits past your plan's limit. The one-hour default exists only on a Claude subscription within the plan's included usage.

Each request that hits the cache resets the timer, so five minutes is the idle gap the cache survives, not a cap on session length. To get an hour with an API key, choose the TTL yourself.